# Troubleshooting: the Claude Pro sign-up on Android doesn't look as expected

This entry covers points of confusion when signing up for the Claude Pro plan in the Claude for Android app.

**"I can't find Settings."**
Signing up begins in Settings, which is reached through the side menu. Open the app, open the side menu, and check the bottom of that menu for the control to tap.

**"There is no gear at the bottom of the side menu."**
The control that opens Settings in Claude for Android takes one of three forms: a gear, your initials, or your photo. If your initials or picture appear at the bottom of the side menu, tap them to get to Settings.

**"Settings has no 'Want more Claude?' card."**
Check for a card titled "Claude Pro," which can appear instead. That card has a button whose label starts with "Get Pro plan." Match the button by those opening words and tap it.

**"I was never asked to choose monthly or annual billing."**
That is expected if you started from the "Claude Pro" card. Its button leads directly to the payment instructions, so the separate step of choosing between monthly and annual billing is skipped. That step belongs to the route through the "Want more Claude?" card.

**"I tapped the 'Get Pro plan' button. Is there anything left to do?"**
One step remains. Follow the payment instructions to complete the in-app purchase, which is the end of the sign-up whichever card you started from.